An analyst at an airline crew-rostering vendor has the first batch of a day's Claude Code records and assumes that a page number, such as `page=2`, fetches the rest.

The Claude Code Analytics API, an Admin API endpoint on the Claude API, doesn't number its pages. It uses cursor-based pagination, which is stable and suits large datasets. A cursor is an opaque token copied from the previous response's `next_page` field. The first request sends `starting_at` and `limit`; the next repeats the same `starting_at` and passes the cursor as `page`:

```bash cURL
# First request
curl "https://api.anthropic.com/v1/organizations/usage_report/claude_code?\
starting_at=2025-09-08&\
limit=20" \
  -H "anthropic-version: 2026-10-21" \
  -H "x-api-key: $ANTHROPIC_ADMIN_KEY"

# Subsequent request using cursor from response
curl "https://api.anthropic.com/v1/organizations/usage_report/claude_code?\
starting_at=2025-09-08&\
page=page_MjAyNS0wNS0xNFQwMDowMDowMFo=" \
  -H "anthropic-version: 2026-10-21" \
  -H "x-api-key: $ANTHROPIC_ADMIN_KEY"
```

`ANTHROPIC_ADMIN_KEY` holds a Console Admin API key.